A wedding photographer is shooting all day tomorrow and keeps Friday for sales calls. She wants eight prospects lined up for that day instead of a short list for today.

The `call-list` skill in Anthropic's Small Business plugin takes two optional arguments that cover this. `--n` sets the number of leads to surface; it accepts 1 to 10 and defaults to `5`. `--date` sets the date to build the call list for, written as `YYYY-MM-DD`, and defaults to today. With neither argument, the skill produces five leads for the current day. The photographer sets `--n` to 8 and gives Friday's date to `--date` in year-month-day form. A request for twelve leads would fall outside the range, since ten is the maximum.